**I like reading transcripts newest first, so I always send `order=desc`. On one enormous Claude Code session the Compliance API says the page is too large to read. Now what?**

Don't resend that request, since this 400 is not one to retry. Read the session oldest first from its first page: drop both `order` and `page`, and raise your client's request timeout to at least 5 minutes.

```bash
curl --fail-with-body -sS --max-time 300 \
  "https://api.anthropic.com/v1/compliance/apps/sessions/local/clls_01HxKpLmNoPqRsTuVwXyZaBc/messages" \
  -H "x-api-key: $ANTHROPIC_COMPLIANCE_ACCESS_KEY" \
  -H "anthropic-version: 2026-10-21"
```

Oldest first is the default order of the local session messages endpoint (Claude Enterprise). Changing direction is not a guaranteed fix, because an oldest-first page can return the same error.